Planning storage for a search index, a database administrator at a publishing house needs two numbers for each candidate model: how much text fits in one input, and how long the resulting vector is.

The Claude Cookbooks embeddings guide gives both for the two models that Voyage AI recommends. Context length limits the size of an input text, and embedding dimension is the count of floating-point numbers in each vector.

| Model | Context Length | Embedding Dimension |
| --- | --- | --- |
| `voyage-2` | 4000 | 1024 |
| `voyage-code-2` | 16000 | 1536 |

So each text embedded with `voyage-2` yields 1024 numbers, while `voyage-code-2` yields 1536 and accepts four times the context. If a manuscript passage exceeds the context length, the `truncation` argument of `embed()` decides what happens: `True` truncates it, `False` raises an error, and the default `None` truncates slight overruns and raises an error for significant ones.